**Q: I've used the Dataverse tooling for years. With the Microsoft Dataverse plugin, I assume I have to tell the agent whether to use the SDK or a CLI each time?**

You don't, according to the plugin's listing in the Claude plugin marketplace. It says the agent automatically selects the tool for each task, which removes the need for manual selection. The division of labor is as follows. MCP handles straightforward reads and writes. High-volume operations and analytics go to the Python SDK. The Dataverse CLI is used for data-plane commands and MCP proxying, while the PAC CLI takes solution and tenant operations. With the Microsoft Dataverse plugin, you describe the goal and the coding agent makes the choice among those four.